# Questions administrators ask about Claude Tag and Terraform

These answers cover the `anthropic_beta_claude_tag_*` resources in Anthropic's Terraform provider, which manage Claude's settings in Slack through the Claude Tag API. The API is in beta and limited to Claude Enterprise organizations.

**Will removing a channel from Claude Tag keep Claude out of it?**

Not reliably. After removal, the channel inherits whether Claude is on, so Claude can return. To have Claude off, keep the `anthropic_beta_claude_tag_slack_channel` resource and write `enabled = false` in its `settings`.

**A colleague changed a channel's setting by hand, and the change vanished. Why?**

Terraform reverts manual edits: most changes made outside Terraform are undone by the next `terraform apply`. Claude Tag read-only mode addresses the problem earlier by stopping most manual edits before they are made.

**Where does `deletion_protection` go when I prepare a removal?**

It goes on the channel resource itself, outside `settings`, with the value `false`. The same apply should normally set `enabled = false` inside `settings`, because the API usually refuses to remove a channel where Claude is on, whether directly or by inheritance. Under a restricted compliance configuration, removal works while Claude is on, and `enabled` should stay unchanged.

**What happens if I destroy an `anthropic_beta_claude_tag_bundle_target` resource?**

That resource is what attaches a Claude Tag Bundle, so destroying it detaches the Bundle. When you stop managing a channel in Terraform and want its Bundles to stay attached, swap each of these resources for a `removed` block with `destroy = false`:

```hcl
removed {
  from = anthropic_beta_claude_tag_bundle_target.support

  lifecycle {
    destroy = false
  }
}
```

Run `terraform apply` afterwards.